Claude Mythos 5.2 thinking blocks are tied to the account that produced them. If a request sends back `thinking` blocks that Claude Mythos 5.2 generated under another account, the API drops them. An application that stores conversations and replays them later should therefore send each one through the account that originally produced it, or through an account linked to that one.